No client-side cleanup is needed before handing a Claude API conversation to another model. Reasoning that the new model is unable to read gets dropped by the API at no charge, while an application that strips it first also forfeits a fallback credit. Replies that never included reasoning, perhaps because the earlier model or setting didn't think, need no repair either when adaptive thinking is in use. The rule for another model's thinking blocks is to send them.